# Reading file and search failures in Claude Code

Claude Code works on files through tools that read, write, edit and search. When one of these operations is refused or fails, the message usually identifies the obstacle. Four cases show how much the right response varies.

Some refusals concern what a path really is. `Cannot use '<path>': it is or leads to a device or process file` appears for paths that end up in `/proc` or `/dev`. The phrase "leads to" means that an indirect route counts as well. The remedy is to give Claude a path that doesn't lead into either directory.

Writes have a related rule for symbolic links, which are paths that point to other files. Claude Code declines to write to one and says `Refusing to write <path>: it is a symbolic link. Write to the link's target path instead`. The write should be aimed at the file that the link points to.

A third failure is specific to Windows. After `EBUSY: Windows couldn't save the file`, close any program that has the file open, and then ask Claude to edit the file again.

The fourth case is easy to misread. `The search failed, so this is not a "no matches" result: matches may exist` reports that the search itself broke down. It says nothing about the contents of the files, so it is not evidence that the pattern is absent.